Copying and pasting is how a veterinary-supply wholesaler moves its order-checking agent from a test setup to the real one, and the two have drifted apart. The developer wants the agent reviewed in pull requests like any other code.

Claude Managed Agents, the hosted service where Anthropic runs the agent loop, supports this through the `ant` CLI, version 2.18.0 or later. The agent is written as `agents/<name>.md`: YAML frontmatter (`name`, `model`, `tools`, `mcp_servers`, `skills`) with the system prompt as the Markdown body. Its sandbox definition, the environment, goes in `environments/<name>.yaml`. `ant apply` syncs those files to the platform:

```sh
ant apply --dry-run -v agents/order-checker.md environments/order-checker.yaml   # prints the plan, changes nothing
ant apply agents/order-checker.md environments/order-checker.yaml                # asks, then creates
```

Running the second command again after an edit updates the resources. The files are named one by one, never `.` or a directory, because a directory is walked and anything else resembling a resource gets created too.